**Q: So I've been playing with Claude Fable 5.2 all afternoon, and honestly it deliberates more than some of my tasks deserve. How do I get it to think less, or more when I need that?**

Change the effort parameter. Claude Fable 5.2 uses adaptive thinking, in which the model decides how much to think and effort steers that decision. You can't switch the thinking off, because it's always on for this model, so effort is your control over depth in both directions. On the Claude API, the default effort for `claude-fable-5-2` is `high`, which is what applies to requests that don't set a level. Pick a different level for tasks that call for a different thinking depth.